At a pottery studio's online shop, a Python service has one agent plan a product launch while a second agent writes glaze descriptions. The owner wants to read those descriptions as they are being written.

Claude Managed Agents (beta, header `managed-agents-2026-04-01`) supports this with event deltas, which are live text previews, on the subagent's thread stream. With the Python SDK, list the session's threads, take one whose `parent_thread_id` is not `None`, and open its stream:

```python
child_thread = next(
    thread
    for thread in client.beta.sessions.threads.list(session.id)
    if thread.parent_thread_id is not None
)

with client.beta.sessions.threads.events.stream(
    child_thread.id,
    session_id=session.id,
    event_deltas=["agent.message"],
) as stream:
    for event in stream:
        if event.type == "event_delta":
            print(event.delta.content.text, end="")
        elif event.type == "session.thread_status_idle":
            break
```

The thread ID is positional and `session_id` is a keyword argument. Deltas can be shed under load, so text that gets published must come from the buffered `agent.message` event.